"Claude says it wants to run a command, and then nothing happens," reports a developer building a static-site publishing helper. She added one of Anthropic's ready-made tools and assumed that a ready-made tool would also execute itself.

The response has stopped with `stop_reason: "tool_use"` because Claude is waiting for her code. Five tools on the Claude API have schemas that Anthropic publishes and trains Claude on: memory, bash, text editor, computer use and browser use. All five are client tools, meaning that Anthropic doesn't execute them. Her application has to read each `tool_use` block, carry out the operation, and send the outcome back in a user message. In Python, with `tool_use` holding the block and `output` holding the result, that message is:

```python
{
    "role": "user",
    "content": [
        {"type": "tool_result", "tool_use_id": tool_use.id, "content": output}
    ],
}
```